Kofi's services each keep configuration under different names, so he can't list the files in advance. He wrote a hook that discovers them when a file changes, but it never fires even once.

Claude Code's FileChanged event runs when a watched file changes on disk, and a hook can update the watch list dynamically by returning `watchPaths`, an array of absolute paths:

```json
{ "watchPaths": ["/Users/kofi/services/billing/config.yaml"] }
```

The catch is that Claude Code starts its file watcher only after something names a file to watch. Kofi's discovery logic had nothing to trigger it. He has to seed the list in one of these ways: a FileChanged group whose matcher names at least one file, a SessionStart hook that returns `watchPaths`, or a CwdChanged hook (run when the working directory changes) that returns `watchPaths`.